To work out what cached tokens cost, multiply a model's base input price by that model's own percentage. Claude Sonnet 5.6 has $2 input and a 5% rate, giving $0.10 per million tokens; Claude Opus 5.6, Opus 5.5 and Sonnet 5.5 use 5% too. Claude Mythos 5.2 has $8 input and a 2.5% rate, giving $0.20; Claude Fable 5.2, Fable 5.1 and Mythos 5.1 share that percentage. Other models use 10%. The result is the prompt caching read price, which has no single figure across models.